Where does a finished vendor contract review get filed? Under Anthropic's commercial-legal plugin for in-house contracts teams, it lands either in the contract lifecycle management (CLM) record or in a Drive folder that the team has listed under house style in `~/.claude/plugins/config/claude-for-legal/commercial-legal/CLAUDE.md`. The document stored there is the full review memo, the format that the vendor-agreement-review skill in claude-for-legal uses by default.